**Checks that depend on what the plugin contains**

A QA engineer is handed a Claude Code plugin with several kinds of parts and asks which checks apply to which part.

Phase 6 of `/plugin-dev:create-plugin`, in the plugin-dev plugin, adds checks that run only if the plugin has the component in question.

- **Skills:** Claude uses the skill-reviewer agent on each one to check description quality, progressive disclosure (a lean core with references and examples) and writing style, then applies the recommendations.
- **Agents:** Claude verifies that `<example>` blocks are clear and triggering conditions are specific, and runs validate-agent.sh on the agent files.
- **Hooks:** Claude runs validate-hook-schema.sh on `hooks/hooks.json`, tests hook scripts with test-hook.sh, and verifies `${CLAUDE_PLUGIN_ROOT}` usage.

A plugin with no hooks, for instance, skips the hook checks.